How should the bottom of a report look? A designer drafting a cash report for a plumbing firm was deciding between a bold sign-off and a plain line of credit.

For pages built by Anthropic's small-business plugin, the shared file `artifact-style.md` settles it. Every artifact, meaning an HTML page that a skill produces, ends the same way, with a quiet, small footer. It uses the `--text-xs` size from the type scale (0.75rem) and the `--line` color, which the panels also use for their borders.

```html
<footer class="page-footer">Generated by <strong>Cash Flow Snapshot</strong> — Small Business</footer>
```

The text reads "Generated by," then the name in bold ("Cash Flow Snapshot" in this sample), then "— Small Business." The fixed ending fits the file's stated aim of one visual system, so that every page a skill produces reads as the same product.